A freelance market researcher on Claude's Max plan missed the small August 2025 trial of Anthropic's browser assistant. By late November she wants to know whether she still has to wait and what has been added since.

On November 24, 2025, after three months of testing, Anthropic made Claude in Chrome, its extension that lets Claude act within the browser, available in beta to all Max plan subscribers. Anthropic listed major updates shipped since the research preview, including scheduled tasks, multi-tab workflows and smarter navigation on sites people use every day. Her plan therefore covered the beta from that date.

The plan name needs care when read later. An editor's note on Anthropic's post "Piloting Claude in Chrome" says that its mentions of Max from before October 30, 2026 include what are now the Max and Ultra plans.